The Levels connector for Claude lets a user view data held in Levels, a service that links a continuous glucose monitor with food logs and lab results. Viewable items include daily stats, glucose readings and spikes, Zones, long-range trends, meals and other Logs, and check-ins. The long-range trends reach back up to 12 months. Zones and Logs are capitalized terms that Levels uses for kinds of data in its service.